**My Zoom app adds event listeners at the top of the file and then calls config. Does the order matter?**

Yes, it matters. The Zoom Apps SDK events reference, part of the zoom-apps-sdk skill in the partner-built Zoom plugin in the anthropics/knowledge-work-plugins GitHub repository, marks two rules as important. Event listeners must be registered only after a successful `zoomSdk.config()` call, so your listener code needs to move below that call. Each event you want must also appear in the `capabilities` array passed to `zoomSdk.config()`.

```javascript
await zoomSdk.config({
  capabilities: ['onMeeting', 'onParticipantChange', 'onAuthorized', ...],
  version: '0.16'
});

zoomSdk.addEventListener('onMeeting', (event) => {
  console.log('Meeting event:', event);
});
```

Here `onMeeting` is both declared as a capability and subscribed to once configuration has succeeded.